**I'm on `anthropic` 1.x for Python. If I pass a header in lowercase and the same name was already set with capitals, which one goes out? And surely the SDK's own headers are protected from this?**

The later entry goes out, and the earlier one is dropped. The 1.x Python SDK compares header names without regard to case when it merges `default_headers`, `extra_headers`, `with_options(default_headers=...)` and `ANTHROPIC_CUSTOM_HEADERS`. A name such as `x-team` supplied later therefore replaces an `X-Team` supplied earlier.

Your second assumption is mistaken: the replacement rule includes headers that the SDK sets itself. Supply a later header with the same name as one of those, in any casing, and your value takes its place.